Claude for Excel deletes inputs and outputs on the backend within 30 days of receipt or generation, except in the cases outlined in the privacy article "How long do you store my organization's data?" After deletion, data is cached for a number of hours so that users can access context in recently closed workbooks. The add-in, available on Pro, Max, Team, and Enterprise plans, does not inherit custom data retention settings that an organization might have set.